**`running in a background agent`**

In Claude Code, the text `running in a background agent` can appear after you run `/resume` in agent view. It tells you that the conversation you tried to resume is running as a background session. There are two ways forward. You can use that background session as it is, or you can stop it and then try `/resume` again.